**My manager wants proof that Transcripts and Safety Cases are flowing into our Cloud Storage bucket. Can I screenshot the files my EFS test requests produced?**

That screenshot wouldn't prove it. When you send test requests to an Enterprise Frontier Safeguards (EFS, beta) workspace on Claude Models on Google Cloud (Anthropic managed), the objects that you see arriving are Sealed Safety Data. They say nothing about whether Transcripts or Safety Cases arrive.

The Claude Console treats these as two storage settings: **Sealed Safety Data storage** and **Safety Case and Transcript storage**. For the second category, open the Workspaces page, select the workspace, and check that **Cases, transcripts** under **Data retention** shows your bucket. If the field is absent or shows something else, contact your Anthropic account team before sending real traffic.